# Profile: Bryan McCann of You.com on search, Claude and agents

Bryan McCann was CTO of You.com when Anthropic published its customer story on the company. Before You.com he led AI research at Salesforce. The company emerged from a vision he shared with Richard Socher, Salesforce's former Chief Scientist, whom the story calls the fourth most-cited researcher in Natural Language Processing (NLP).

The two saw early in their careers that large language models could remake online search. In McCann's account, the search box was where people began whenever they needed, wanted or wanted to do something, and the opportunity was large "if AI could better understand their search motivation."

On Claude, which You.com integrated across its features, McCann reported a gain for many users: "The reasoning, agentic capabilities, tool use, and overall answer quality for many users has increased so much." The story attaches no model version to that remark.

Asked about direction, he pointed to shared agents. You.com's plans at the time centered on customization and multi-agent systems, and McCann said, "We're starting to make it multiplayer, allowing people to configure, create, and share custom agents using the model of their choice."

His longer forecast concerned barriers to entry. "I think the time to execution will drop for many things—using AI is like having access to designers, engineers, PMs, CFOs, etc.," he said. He expected this to give more equal access to knowledge and experience, "allowing more people to go from an idea to a business or product much faster."